`chat_cowork_unified_metrics` is the object in which the Claude Enterprise Analytics API reports usage of Chat and Cowork unified, the experience that brings Cowork's features into claude.ai chat. The object appears in user activity and in skill, connector, and plugin usage. Activity summaries count the same usage in three fields: `chat_cowork_unified_daily_active_user_count`, `chat_cowork_unified_weekly_active_user_count`, and `chat_cowork_unified_monthly_active_user_count`.